A session in Claude Managed Agents (beta) is a stateful resource. Its transcript does not disappear when the agent finishes working; it persists until you delete it. Managed Agents is also not eligible for zero data retention (ZDR), with a single exception for self-hosted Managed Agents under Legacy ZDR. Removing a transcript is an action that you take yourself.